Steering a reply from Claude Fable 5.2 or Claude Mythos 5.2 is done with instructions in the system prompt, and requests should go out without `top_k`, `top_p`, or `temperature`, the sampling parameters. Writing the opening of the assistant's message yourself is not an option, because the Messages API answers with a 400 error. That rejected technique is called prefill, and Claude Fable 5.1 rejects it in the same way.